When a user tells Claude "done", "finished", that they called someone or sent something, or asks to tick off or close an item, the matching GoHighLevel tasks can be marked as done. Reopening tasks is possible too, for a single task or a group. The exact tasks involved are displayed first and approval is required before the update. In the Task Manager for GoHighLevel plugin, this job falls to the skill named complete-tasks.